**What does the first request to Claude look like in the Wolfram Alpha recipe?**

*Quick one from someone new to tool use: do I send the user's raw question, or does the cookbook example add instructions around it?*

It adds instructions. The Claude Cookbook's Python recipe for Wolfram Alpha (April 3, 2024) embeds the question in a short template before calling the Claude API:

```python
prompt = f"""Here is a question: {user_message}. Please use the Wolfram Alpha tool to answer it. Do not reflect on the quality of the returned search results in your response."""

message = client.messages.create(
    model=MODEL_NAME,
    max_tokens=4096,
    tools=tools,
    messages=[{"role": "user", "content": prompt}],
)
```

The template asks Claude to use the tool and to leave out commentary on the quality of the results. `MODEL_NAME` is `"claude-haiku-5-5"`, `tools` holds the `wolfram_alpha` definition, and this first call sets `max_tokens` to 4096.